To measure the size of a prompt in tokens for `claude-opus-5-6` on the Claude API, take the conversation and system prompt you plan to send and submit them for counting first. In TypeScript, the variables `messages` and `system` below hold those two pieces.

```typescript
import Anthropic from "@anthropic-ai/sdk";

const client = new Anthropic();

const countResponse = await client.messages.countTokens({
  model: "claude-opus-5-6",
  messages: messages,
  system: system,
});
console.log(countResponse.input_tokens);
```

The method doing the work is `client.messages.countTokens`, and `countResponse.input_tokens` is the field that carries the total.